**Create, save, and leave the previous key running**

Suppose a company that serves Claude to end customers from its Google Cloud project wants to stop using its current encryption key. It makes an additional key and saves it through the process used for saving a new bucket. Data stored earlier is the reason for one further obligation: Anthropic still needs the original key for it, so that key is kept functional through its expiry. Those steps make up key replacement for Enterprise Frontier Safeguards (EFS), a beta feature, on Claude Models on Google Cloud (Google managed).